While upgrading a kiosk-testing agent to the newest version of Claude's computer use tool, a developer searches for a new opt-in header to replace `computer-use-2025-11-24`. She assumes each version comes with its own.

The `computer_toolset_20260801` toolset has none; requests that use it are sent without a computer use beta header. The two earlier tool versions are in beta and need theirs, so migrating means dropping whichever of these the requests carry:

```
anthropic-beta: computer-use-2025-11-24
anthropic-beta: computer-use-2025-01-24
```

If the agent uses an SDK, she removes the `betas` argument. The equivalent is `Betas` in C# and Go, `.addBeta()` in Java and `.add_beta()` in Rust. She then calls the Messages API through the standard client rather than the beta namespace. This step belongs in the same change as the rest of the migration, such as setting the `tools` entry's `type` to `computer_toolset_20260801`.